`profile` on an aliased `provider "anthropic"` block names the organization-level profile when one Terraform configuration handles both organization resources and Managed Agents resources on the Claude API. Beside it sits the default block, which has no alias and uses a workspace credential. The split gives each block only the access it needs. One restriction applies to the aliased organization block: it can't set `workspace_id`.

```hcl
provider "anthropic" {
  alias           = "admin"
  organization_id = var.organization_id
  profile         = "admin"
}
```